Whether a person uses Claude in the browser at claude.ai, on a computer through the desktop app, or on a phone through the iOS or Android app, several connected Google accounts are supported. That coverage applies to Gmail, Google Calendar, and Google Drive. Anthropic offers this multiple-accounts feature as a beta to users on Free, Pro, and Max plans.